**Q: What do I actually get back when iterating batch results with the Anthropic Python SDK, and which attributes reveal a refusal?**

`client.messages.batches.results(batch_id)` yields one entry per request, and each entry has a `custom_id` and a `result`. Spotting a refusal takes two checks in sequence: first that the result type is `succeeded`, then that the message's stop reason is `refusal`.

```python
client = anthropic.Anthropic()
batch_id = os.environ["MESSAGE_BATCH_ID"]

for entry in client.messages.batches.results(batch_id):
    result = entry.result
    if result.type == "succeeded" and result.message.stop_reason == "refusal":
        print(entry.custom_id)
```

Here `MESSAGE_BATCH_ID` holds the ID of a Claude Message Batch that has ended. The type check alone can't identify refusals, because a request declined by a safety classifier is also reported as `succeeded`.